`RAW_DATA_TYPE_SHARE` is the raw data type that an app passes when subscribing to screen share frames in the Zoom Meeting SDK for Windows. It takes the place of `RAW_DATA_TYPE_VIDEO`, the type used for raw video capture. The pattern around it matches video capture: an `IZoomSDKRenderer` holds the subscription, and an app-implemented `IZoomSDKRendererDelegate` receives the frames. The partner-built Zoom plugin in Anthropic's knowledge-work-plugins repository shows the renderer's subscription as:

```cpp
subscribe(userId, RAW_DATA_TYPE_SHARE)
```